**Planning a guard for commands and skills in Claude Code: command hook, HTTP hook, or mod**

A team wants to check typed commands and skill shell commands before they take effect in Claude Code. The plan involves two choices: the event, and the kind of handler.

**The events.** `UserPromptExpansion` fires at the point where a command typed by the user expands into a prompt. The prompt has not reached Claude yet, and the hook can block the expansion. `PreSkillShellCommand` fires while a skill is loading, before the skill's injected shell command runs, and the hook can block that command.

**The handler.** When an event fires and a matcher matches, Claude Code sends the handler JSON context about the event. Delivery depends on the hook type:

| Hook type | How the JSON arrives |
| :- | :- |
| Command hook | On stdin |
| HTTP hook | As the POST request body |

Either handler can examine the JSON, act on it, and return a decision if it has one. Returning a decision is optional.

**Where mods fit.** A mod is a plugin that registers its hooks as JavaScript functions, which Claude Code calls in its own process. These function hooks can act on events and can also draw in the interface, so a mod is the option to look at when something must be drawn on screen. Adopting one does not displace the guard, because shell command, HTTP, MCP tool, prompt, and subagent hooks continue to work next to mods.